`adata.uns['_scvi_manager_uuid']` and `adata.uns['_scvi_adata_minify_type']` are two entries on an AnnData object that can be printed to view registered data. Both appear in the data preparation reference of the scvi-tools skill in Anthropic's Bio-Research plugin, as part of checking the setup of an object `adata` that has been registered for a scvi-tools model with `setup_anndata()`.

```python
# View registered data
print(adata.uns['_scvi_manager_uuid'])
print(adata.uns['_scvi_adata_minify_type'])
```